Error handling for structured outputs on Claude Sonnet 5.5 should account for the 429 error tied to schema compilation, since every Claude model is subject to it. Nothing else under the "Schema compilation" heading of the Claude API's schema rules describes Claude Sonnet 5.5, Claude Mythos Preview or any other model with a version of 5.5 or lower. The remaining points there concern later models alone.